# Checking three environments for at-risk volumes: an annotated shell session

A team runs self-hosted Claude Managed Agents 0.16.0 on Kubernetes with three environments, in namespaces that it named `research`, `support`, and `staging`. Upgrading from 0.16.0 or any earlier release can permanently remove the `/workspace` volumes of sessions that were deleted or lost in a restore, so the team looks for those sessions first.

The evidence is in the log of the dispatcher, the component that manages an environment's sandboxes. The check has to run once per environment, so a loop supplies each namespace:

```bash
for ns in research support staging; do
  echo "== $ns"
  kubectl -n "$ns" logs deployment/cma-dispatcher --since=6m \
    | grep "could not check the claim's session" | grep "403 Forbidden"
done
```

**Reading the output.** Every matching line identifies one session, and its name comes right after `session_id`.

**Handling a gap.** One engineer expects a deleted `support` session that isn't listed. The dispatcher emits these lines every 5 minutes, so she waits and reruns the loop.

**Saving the files.** With the list in hand, the team copies what it wants from those sessions' volumes, using its own Kubernetes tools.

**Timing.** All of this happens before the old release is stopped. That matches the general rule for special-case upgrade work in self-hosted Claude Managed Agents: do it while the old release runs, and confine setting changes to the new release's files, except where a particular case directs otherwise.